The `user.interrupt` event in Claude Managed Agents does not stop a session at the instant it is sent. After the client sends it, the session keeps running until it reaches a safe boundary, and only then goes idle. Client code should therefore not treat the return of the send call as proof that the agent has halted; work may still be in progress for a while.